A retired bus driver is about to link his finance app to Claude and asks his daughter a practical question: does he have to type his app password into the chat? With the Copilot Money connector, he does not. Sign-in uses OAuth, a login standard, which Copilot Money describes as "the same secure login standard used by our data aggregators". Copilot Money says that, as a result, Copilot credentials are never shared with the AI tool. The company also gives one piece of advice for the step before connecting: it recommends reviewing the AI tool's privacy policy to understand how the data may be used. So the order for him is to read that policy first, then select "Add to Claude" on the Copilot Money marketplace listing and complete the OAuth sign-in.